# The Chain of Trust from an EKS Cluster to a Claude Message

Workload Identity Federation (WIF) lets an EKS pod prove its identity to the Claude API with a JSON Web Token signed by its cluster's OIDC issuer. Three links turn that token into a working request.

**The issuer establishes whose signature counts.** A federation issuer has a `name`, an `issuer_url` and a `jwks` setting. EKS publishes its JWKS endpoint publicly, so `jwks` is `{"type": "discovery"}`. The `issuer_url` has to equal the token's `iss` claim exactly. Every EKS cluster has its own OIDC issuer, so three clusters mean three registered issuers.

**The rule establishes who the token becomes.** A federation rule cites its issuer through `issuer_id` (`fdis_...`). Tokens that satisfy its `match` block map to the Anthropic service account in `target`, written `{"type": "service_account", "service_account_id": "svac_..."}`. The rule also holds a `name`, a `workspace_id` (`wrkspc_...`), an `oauth_scope` such as `workspace:developer`, and a `token_lifetime_seconds` such as 3600.

**The exchange produces the credential.** When it works, the response holds an `access_token` that begins with `sk-ant-oat01-` and an `expires_in` counted in seconds. Code that uses the Anthropic Python SDK leaves both the exchange and the refresh to the SDK:

```python
import os

import anthropic
from anthropic import IdentityTokenFile, WorkloadIdentityCredentials

client = anthropic.Anthropic(
    credentials=WorkloadIdentityCredentials(
        identity_token_provider=IdentityTokenFile(
            "/var/run/secrets/anthropic.com/token"
        ),
        federation_rule_id=os.environ["ANTHROPIC_FEDERATION_RULE_ID"],
        organization_id=os.environ["ANTHROPIC_ORGANIZATION_ID"],
        service_account_id=os.environ["ANTHROPIC_SERVICE_ACCOUNT_ID"],
        workspace_id=os.environ.get("ANTHROPIC_WORKSPACE_ID"),
    ),
)

message = client.messages.create(
    model="claude-opus-5-6",
    max_tokens=1024,
    messages=[{"role": "user", "content": "Hello from EKS"}],
)
```

`IdentityTokenFile` receives the path where the Pod spec mounts the projected token.